In-house counsel at an Enterprise customer already reviews what employees type into Claude chats and what happens in their Cowork sessions. Lately, more tasks are being passed to Claude through Slack, and the lawyer asks whether that activity can be examined alongside everything else or needs a separate process.

It can be examined together. Since the Compliance API returns transcripts of Claude Tag sessions started in Slack, what people hand to Claude in Slack can be part of the same compliance review as their chats and Cowork sessions. Anthropic lists security and legal as the departments this feature is aimed at.

The capability was announced on November 3, 2026, as a beta for Claude Enterprise organizations. Counsel can fold the Slack transcripts into the review that already covers chats and Cowork.